# A loop of synchronous Claude calls that could cost half as much

A script that walks through a large dataset and waits for Claude's reply to each row pays the standard price for immediacy it may not need. If nobody is waiting on the individual answers, the same Messages requests can be submitted together for asynchronous processing. The bill drops by 50 percent, throughput goes up, and the typical job finishes in under an hour. The Claude Platform feature that does this is the Message Batches API.